Pods in a weather-alert service's Kubernetes cluster call the Claude API with a key that was pasted into a cluster secret a year ago. Rotating it means a calendar reminder and a nervous redeploy, and the operator would prefer that pods simply prove who they are.

Workload Identity Federation, launched on May 4, 2026, does this. A workload authenticates to the Claude API with a short-lived OIDC token issued by the developer's own identity provider, in place of a long-lived static API key. Kubernetes is a supported provider, along with AWS IAM, Google Cloud, GitHub Actions, Microsoft Entra ID, Okta, SPIFFE and more.

Setup happens in the Claude Console, where the operator configures the issuer and the federation rules. After that, the SDK exchanges and refreshes tokens automatically, so the service needs no renewal code.